**Annotated instructions for an agent doing a three-hour refactor**

A team runs self-hosted Claude Managed Agents on Kubernetes and expects one turn to last about three hours. The sandbox, which is where the agent runs commands and keeps files, stops after about 1 hour on Kubernetes and Docker Compose, and a new one takes over the turn. The team adds four lines to its message, each for a reason.

*"Keep notes and intermediate output under `/workspace`, never under `/tmp`."* Everything in `/workspace` reaches the new sandbox, including files left by a tool call that was cut off. The contents of `/tmp` do not.

*"Commit and run `git push` after each module."* Only part of the agent's work carries across the switch, so a long turn should push or upload results along the way. The team brought the code in by attaching a Git repository to the session, and a push is the matching way out. An upload by the agent also works, and on these two platforms the Files API can attach input files and download a session's outputs.

*"Before running tests, confirm that the test server is up."* The agent starts that server as a background command, and the new sandbox does not restart background commands. Changes to memory stores that were still unsaved at the switch are lost too.

*"Use only commands that are safe to repeat."* A tool call interrupted by the limit runs again from its beginning. A command that appends an entry to a changelog could therefore append it twice. The exception is a call that the team's client approved: that one returns an error in the new sandbox and is not rerun.